An AI governance lead getting started with Anthropic's Claude for Legal has `/ai-governance-legal:use-case-triage` as the first command, available from the `ai-governance-legal` plugin. Counsel who handle regulatory or compliance work begin instead with `/regulatory-legal:reg-feed-watcher`, part of `regulatory-legal`. Both law-firm and in-house litigators are pointed to the same starting command, `/litigation-legal:matter-intake`, which requires installing the `litigation-legal` plugin.